The Account Intelligence breakout of Anthropic's agent-sdk-workshop proposes tuning the system prompt of its renewal-briefing agent for evidence threshold and for playbook adherence. For evidence threshold, participants compare "Flag any risk signal" with "only flag risks with multiple confirming data points". For playbook adherence, they try the line "Always check the churn-signals KB before assessing health", where KB is the mock sales playbook knowledge base, and see whether being explicit helps.